Which model has web fetch available on the Claude API and Microsoft Foundry specifically, out of the four platforms that offer the tool? The answer is Claude Mythos Preview, whose model ID is `claude-mythos-preview`. Anyone planning for that model to read URLs or online PDFs with the tool picks one of those two. On Foundry, deployments hosted on Azure support only the basic `web_fetch_20250910` version.